Two Intuit apps (Intuit Credit Karma and Intuit TurboTax) and two carrying the Uber name (Uber and Uber Eats) are among the non-work apps a person can link to Claude. The other eleven are Viator, Tripadvisor, Thumbtack, Taskrabbit, StubHub, Spotify, Resy, Instacart, Booking.com, Audible and AllTrails. Together they make up the fifteen everyday apps that, according to Anthropic's Claude changelog, now work with Claude through connectors.